**Q: I was browsing Anthropic's bio-research plugin and saw something called "The Altitude Dance." What is that?**

"The Altitude Dance" is the nickname of Decision Tree Navigation, Skill 5 within the scientific-problem-selection skill of the bio-research plugin. The plugin lives in the GitHub repository anthropics/knowledge-work-plugins. Decision Tree Navigation teaches researchers to move fluidly between two modes: execution, called Level 1 (getting stuff done), and strategic evaluation, called Level 2 (critical thinking). Its reasoning is that research projects rarely unfold linearly and require frequent course correction, so a scientist needs to be able to switch between doing the work and judging where the work should go next.